`aws_region` has to point at a region where your AWS account has Claude Managed Agents when the Anthropic Terraform provider uses `platform = "bedrock"` (Claude Managed Agents on Amazon Bedrock). Otherwise, any run that reads or deletes a resource halts with `Cannot tell whether the resource exists`, and nothing is dropped from state. To recover, check `aws_region` along with `workspace_id`, the Amazon Bedrock project, and run the command again. Keep `terraform state rm` for the case where the resource is really gone.